Effort level affects the balance of quality, speed and cost when using Claude models, according to Anthropic's July 24, 2026 article on model selection. Anthropic says higher-class models at higher effort offer the best possible performance. It also says higher-class models at lower effort can sometimes be more efficient than smaller models.